Translating a mobile app starts with finding every user-facing string, and a localization agent on the Claude API spends minutes on it. Each search is a shell command, and the commands run strictly one after another. The developer considered running them all at once, but the same shell tool also pushes commits.

The slowdown comes from tool shape. When actions run through bash, the harness, the code that handles Claude's tool calls, can't tell a parallel-safe `grep` from a parallel-unsafe `git push`, so it must serialize them. Parallel-safe means that a call can run alongside others without conflict. Dedicated read-only tools such as `glob` and `grep` can be marked parallel-safe. The developer promotes file-finding and text search to those two tools and marks them that way in the harness. Searches can then run together, while bash commands, including `git push`, still run one at a time.